# The `BetaProjectTagKey` object

`BetaProjectTagKey` is the object returned by the Claude API's Get Project Tag Key endpoint (beta, for eligible Claude Enterprise organizations). It represents one tag key the organization defined in claude.ai. An example 200 response:

```json
{
  "id": "id",
  "allow_any_value": true,
  "allow_on_chats_and_sessions": true,
  "archived_at": "2019-12-27T18:11:19.117Z",
  "created_at": "2019-12-27T18:11:19.117Z",
  "key": "key",
  "type": "project_tag_key"
}
```

Here `archived_at` and `created_at` are timestamps, both `allow_` fields are true, and `type` is `"project_tag_key"`.